**Worked example: one turn with three toolset calls**

Suppose an agent loop on the first-party Claude API declares the hosted computer toolset, as the computer-use-best-practices demo in Anthropic's claude-quickstarts repository does in hosted mode:

```json
{"type": "computer_toolset_20260801"}
```

The entry is nameless, goes out without a beta header or display size, and gives the model one member tool per action. Any coordinates are read in the pixel frame of the screenshots the loop has sent.

Now imagine a response with three `tool_use` blocks, where the second one fails:

| Block | `name` | `toolset_name` | Outcome |
|---|---|---|---|
| 1 | `left_click` | `"computer"` | Runs and succeeds |
| 2 | `left_click` | `"computer"` | Runs and fails |
| 3 | `zoom` | `"computer"` | Not run |

**Routing.** Each block is named after its action, and its input has no `action` field. The demo's `ToolCollection.run` looks at the pair `(toolset_name, name)` and folds the name back into `action`. The explicit `ComputerTool` class can therefore handle these calls, including `zoom`, which the toolset enables by default.

**Execution.** The calls run one after another in block order. Once block 2 fails, block 3 is skipped, since it assumed the earlier action worked. It still gets an answer: a result with `is_error: true` and the contract's `"Not executed: …"` text.

**Results.** All three `tool_result` blocks must carry the same `toolset_name` as their `tool_use` blocks, here `"computer"`. Had the turn also called an ordinary tool such as `bash`, its result would have to omit that field. In the demo, `_tool_result_block` does the stamping, and it also covers the `[interrupted by user]` results that are filled in after Ctrl-C.